**I was going to reuse one identity-provider JWT for both Claude API federation and the client assertion. My federation rule has no audience set. Will that work?**

Usually not. In Linked billing, a beta feature of Claude Platform OAuth apps, a federation rule with a blank audience expects `https://api.anthropic.com`. The client assertion sent to `auth.claude.com` must carry exactly one audience, your app's **Expected audience**, and that value typically differs. Request two JWTs from your identity provider, one per audience, and keep them in separate files. The SDK and CLI pick up the federation JWT from the file named in `ANTHROPIC_IDENTITY_TOKEN_FILE`. Put the client assertion in the file named in `CLIENT_ASSERTION_FILE`.